A finance analyst who tracks cloud spending learns that her company will keep its Claude inputs and outputs in its own storage. She wants to know which storage services qualify and whose invoice will show the cost.

Customers of Anthropic's Enterprise Frontier Safeguards (EFS), which monitors for misuse using data in customer-controlled storage, can use Amazon S3 or Google Cloud Storage in their own account. Which one applies depends on where they use Claude. The cloud provider bills the customer for that storage as usual. The charges include reads, writes and key operations, plus any applicable network transfer, so her forecast needs to account for that activity in addition to the stored data itself.